# Decision Guide: Will the Vault Route Work for Your Sentry Organization?

The Sentry triage quickstart in Anthropic's claude-quickstarts repository connects a scheduled Claude Managed Agent to Sentry's hosted MCP server, `mcp.sentry.dev`, with a token kept in a Managed Agents vault. Whether that works depends on the organization's policies.

**The fixed constraint.** A vault offers two MCP credential types, `mcp_oauth` and `static_bearer`. Each presents its token as `Authorization: Bearer <token>`, and neither has a field for a different scheme.

**What Sentry does with it.** By the quickstart's account, Sentry's hosted server reads `Bearer` as a token from its own OAuth flow. Such a token is bound to the user who approved it and inherits that user's standing in the org.

**Is the organization SSO-enforced or otherwise policy-restricted?** It can reject the token on every call. The quickstart reports seeing this as 403s on Sentry's own org and advises assuming that any SSO org may behave the same way until a manual run proves otherwise.

**Did setup finish cleanly?** That settles nothing, because consent completes and the credential saves either way. For this reason `oauth_setup.py` runs `mcp-oauth-validate` right after creating the credential, which catches the rejection when the probe is able to.

**Can an org auth token or internal integration token replace it?** Those are the fix such orgs expect, but they reach the server only as `Authorization: Sentry-Bearer <token>`. That scheme is fixed by `mcp.sentry.dev`, no org can change it, and the vault cannot send it.

**If the token is rejected.** No in-vault workaround exists. The quickstart's README gives the details and a `sentry-cli` alternative under "Known limitations".